**Two accepted ranges: `^3.24.1` and `^4.0.0`**

As of release 0.1.71, a project using the TypeScript Claude Agent SDK could satisfy one of its peer dependencies with either `^4.0.0` or `^3.24.1`. The `^3.24.1` range had been declared first, in release 0.1.10, and 0.1.71 placed `^4.0.0` beside it as an alternative. The package these ranges applied to was zod.